To produce evaluation results in `../data/results.csv` for Anthropic's Text-to-SQL with Claude cookbook (claude-cookbooks repository), a developer changes into the `evaluation` directory with `cd` and runs Promptfoo against the configuration file found there:

```
npx promptfoo@latest eval -c promptfooconfig.yaml --output ../data/results.csv
```

Credentials must be set beforehand. For Anthropic's API that means `export ANTHROPIC_API_KEY=YOUR_API_KEY`, and other selected providers need whatever keys they require.